**Q: What has to be set up before tres-data-collection-commit can run?**

Three things. First, the TRES Finance MCP must be connected, with its tools `get_viewer`, `execute`, `build_query` and `introspect` available. Second, the org must be authenticated, meaning `get_viewer` succeeds and returns an `orgName`. Third, at least one wallet must already be onboarded. A commit, the Tres Finance step that pulls on-chain data, has nothing to collect when there are no wallets, so in that case the skill points the user to `tres-wallets-upload` first. Both skills are part of the TRES Finance plugin for Claude Code.